**So I've got `RefusalFallbackMiddleware` on my Claude client in PHP. Is that the whole setup, or do my chat calls change too?**

The calls change as well. The middleware is the PHP SDK's client-side retry for refused `->beta->messages` calls on providers without server-side fallbacks, and it works alongside a `BetaFallbackState` object. Create one state per conversation and pass it on that conversation's requests as `requestOptions: ['fallbackState' => $state]`. Both classes live in the `Anthropic\Lib\Middleware` namespace.

```php
use Anthropic\Lib\Middleware\BetaFallbackState;

$state = new BetaFallbackState(); // one per conversation

$message = $client->beta->messages->create(
    model: $model,
    maxTokens: 16000,
    messages: $history,
    requestOptions: ['fallbackState' => $state],
);
```

A new chat gets a new state object. On `MantleClient` and `Foundry\Client`, write the retry yourself.